Claude's deal preparation artifact, built from comparable deals in a connected CRM, can report sales cycle length, average discount, main objections and win rate by cycle length. In one healthcare example, wins averaged an 87-day cycle and a 12% discount, losses ran 110+ days with price as the primary objection, and deals reaching contract within 90 days won 75% of the time versus 33% for longer cycles. It also included a deal-by-deal breakdown, names of winning reps and note excerpts.